**Q: Where's the Manual/Auto switch in Claude? Web and iPhone.**

It's in the message box, if your message box has the setting. The permission mode applies to the whole conversation. **Manual** makes Claude ask before using a connector tool set to **Needs approval**, and **Auto** lets Claude use it without asking unless an automated check flags the action as risky.

In claude.ai and the Claude desktop app, select the button showing the current mode, **Manual** or **Auto**, to open the **Permission mode** menu.

In Claude for iOS and Android, select **+** and look at the **Permission** row, which shows the current mode. Select that row, then choose **Manually approve** for Manual or **Automatically approve** for Auto.